Session-based modeling is a key feature of the Fusion MCP server, the software that connects Claude to a live Autodesk Fusion session. It lets a user create, modify, and inspect three kinds of things in Fusion: 3D geometry, sketches, and features. The user does this through natural language prompts.